**Q: I've always assumed claude.ai connectors were for chat only. Do I have to set up my issue tracker from scratch to use it in Claude Code?**

No. The connectors you add in claude.ai are available in Claude Code, both in the terminal and in cloud sessions. The condition is that you sign in to Claude Code with your Claude account. A connector links Claude to an outside app or service so that Claude can find information there and take actions for you. An issue tracker connector that you added in claude.ai is therefore available in Claude Code once you're signed in that way.